Ingrid runs IT for an architecture studio and set old chats in Claude Desktop to clear out after a fixed number of days. She never configured which home view the app opens with. Now she sees a configuration warning, and she wonders which clock applies to the tasks that her colleagues start.

Claude Desktop v4.16336.0 (2026-11-03) made a breaking change to `desktopHome`. At launches after 12:00 PM PT on November 10, 2026, an unset key reads as `standard`, even where `chatSessionRetentionDays` is set. New conversations that are Cowork tasks are deleted by `coworkSessionRetentionDays`, not by `chatSessionRetentionDays`.

Ingrid should therefore set both keys. Administrators see a configuration warning where the two differ, so giving them the same number of days removes the mismatch that the warning reports.